Release day is approaching, and Wei, a QA lead, learns that much of the team's Zoom code was modeled on example projects. How far should those examples be trusted? The Rivet SDK skill in the partner-built Zoom plugin for Claude recommends treating the Zoom Rivet sample repositories as patterns and not as a strict source of truth. It also recommends re-checking the TypeDoc reference and the changelog before each release.

The skill's own validation shows why caution is warranted. It found older `team-chat-apps` documentation paths in some docs and samples, inconsistent environment variable names across repositories, and some README commands that imply one port where receivers may use `base+1` or per-module ports. Wei can add two recurring items to the release checklist, one for the TypeDoc and one for the changelog, to be completed before every release.